**Q: I want to try the `updates` display mode for thinking from my Ruby app. Which release of the Anthropic Ruby SDK do I need, and did anything else ship with it?**

You need version 1.66.0 or later. That release of the Anthropic Ruby SDK, dated 2026-08-26, added the `updates` thinking display mode as a beta feature.

Version 1.66.0 also added support for Organization API endpoints, which version 1.75.0 (2026-09-30) later reported as generally available. It added discriminator enums to the SDK's discriminated union modules too. A discriminated union is a type whose variants are told apart by one field, and the discriminator enum lists the values of that field. Version 1.72.0 (2026-09-18) built on this by accepting the discriminator enum in union `.new` signatures.